**How do I stop a Python Agent SDK run from loading my Claude Code settings?**

Pass an empty list as `setting_sources` in `ClaudeAgentOptions`. With `setting_sources=[]`, the run is self-contained and loads neither user-level nor project-level Claude Code settings.

```python
options = ClaudeAgentOptions(
    cwd=str(WORKSPACE),
    model=MODEL,
    allowed_tools=["Read", "Write", "Edit", "Glob", "Grep", "Workflow"],
    permission_mode="acceptEdits",
    max_turns=40,
    setting_sources=[],
)
```

`WORKSPACE` stands for your working folder and `MODEL` for the model you picked. The Claude Cookbook example on dynamic workflows (JavaScript scripts that Claude writes to orchestrate many subagents) is configured this way. It states the working directory, model, allowed tools and permission mode directly in code and loads nothing from those settings.